**Able to see a tunnel but not change it**

Being able to view the **MCP tunnels** page and a tunnel's details in the Claude Console, while being unable to alter anything, matches the permissions of the developer role. Rotating the token, managing certificates, archiving a tunnel or creating a new one takes more. For MCP tunnels on Claude Platform, which are in research preview, those actions need the organization's admin role.